# Observe and enforce: the two modes of a Claude Approvals policy

Claude Approvals is a check on GitHub pull requests that reports who still has to approve. A repository configures it with a policy file at `.claude/approvals.yml`, and that file's `mode` key takes one of two values.

With `mode: observe`, the **Claude Approvals** check displays the decision that the policy would make. Claude approves nothing, and the check normally counts as passing. With `mode: enforce`, the check can block a merge, and Claude can approve wherever the policy permits it. Because `enforce` is the default, a policy file that has no `mode` line is an enforced policy.

Observe mode is a trial of the rules, but it costs money. Approvals charges the organization's usage credits for the model runs that a policy starts, in either mode. Billing can begin, and it continues, while usage credits are turned off. An Owner or Claude Ship admin who wants no policy file to start billing can turn off Approvals for the whole organization.

The trial is over when the check titles seen in observe mode agree with what the reviewers decide. Three decisions come before the switch:

- **Files.** Some files need a person's approval whatever Claude finds. A rule covers them, with its `paths` list narrowed to those files.
- **Branches.** Enforcement reaches pull requests into branches other than the default branch, so the team lists every branch whose merges the check should gate. On those branches, a pull request that touches no covered file receives no check, and a required check is left waiting.
- **GitHub's required approvals.** The number of approvals that GitHub requires stays unchanged until the last step of the switch is done.